**The engine and the car: how Replit describes its relationship to Claude**

Michele Catasta, President and Head of AI at Replit, explains the company's AI agent with an analogy reported in Anthropic's case study: "Models are like the car engine, and we're building the entire car around it ourselves." Replit's agent builds software from natural-language descriptions, and Catasta says it needs "a high IQ level." In his view, model power is what makes the difference in removing the barrier of entry to coding.

**Choosing the engine.** Replit picked Claude as its agent's underlying model in 2024 and has kept it through multiple generations of Anthropic models. By Catasta's account the decision dates to the arrival of Sonnet 3.5, and he claims that since then "Anthropic has had the best coding models on the market."

**Changing the engine.** New Anthropic models set the rhythm of Replit's releases, since each one becomes the foundation for a new agent version that often ships the same day. "The moment Anthropic launched the new model, we launched our new agent the same day," Catasta said. He likened early research previews to "receiving a shiny toy at Christmas."

**What surrounds the engine.** Sessions of Agent 4, the version covered in the case study, rest on Google Cloud's Agent Platform stack. Cloud Run provides instant deployment, Cloud SQL databases are provisioned automatically, BigQuery is integrated for analytics, and Google's CDN handles global delivery. For enterprise customers, the platform's security infrastructure lets Agent 4 work with sensitive codebases and credentials.